Consider an agent on Claude Fable 5.2 whose users pause between turns. With the model's default adaptive thinking, it can refresh its 5-minute prompt cache by replaying the last request at `max_tokens: 0`, and the same holds on Claude Fable 5.1. A workload whose requests use structured outputs, force a tool choice, or set `thinking.type: "enabled"` cannot do this, because the zero-token replay is rejected. For such traffic, the way to hold the cache across pauses is the 1-hour cache duration.